**`all` and `none` in web_fetch `url_sources`**

`all` and `none` are attributes of `client_tool_results` and `server_tool_results`, the blocks that report which tools' results contribute URLs for web_fetch in the `anthropic_beta_agent` data source. That data source retrieves a Managed Agents agent in the Anthropic Terraform provider, which is in public beta. The nested schemas of `all` and `none` are empty and define no fields. A `tools` list exists only in the other two attributes, `except` and `only`.

```
tools.agent_toolset_20260401.configs.web_fetch.url_sources.client_tool_results.all
tools.agent_toolset_20260401.configs.web_fetch.url_sources.client_tool_results.none
```